`next_page` is the pagination cursor in a response from List Agents, the beta Claude Managed Agents endpoint on Amazon Bedrock. Its value is an opaque string that begins with `page_`. Passing that value as the `page` query parameter of the following request retrieves the next set of agents. When no more results remain, `next_page` is either null or left out of the response.

```
GET /anthropic/v1/agents?page=page_N
```